Redo is a plugin listed on the Claude marketplace at claude.com. Its listing describes it in one line: "Manage returns, analytics and the rest of your Redo store from Claude." The intended users are merchants who run a Redo store. With the plugin added, such a merchant can work on returns and store analytics, along with the other parts of the store, from within Claude.